The **Block other accounts after a member signs in** switch in the Enterprise Admin Console leaves two routes open in Claude Desktop: people can set up an inference provider in the app, and they can use the Claude API account sign-in. On devices that use standard Claude Desktop, setting `deploymentMode` to `1p` in a managed profile stops both. The block doesn't apply on those devices, so the same profile should also set `forceLoginOrgUUID`, the key that limits sign-in to your organization.